A real estate agent who has photos and clips of a property and wants a listing video can build one without leaving Claude. The result combines smooth camera moves with music, a title, an agent card and a voiceover drawn from the agent's own recording or script. One condition applies to all of the output: a small "Made with Just Listed" tag appears on every video. That tag names the tool responsible, Just Listed, a plugin offered in the Claude marketplace.